The frontend-design skill, custom instructions for Claude that Anthropic showed as an example in its November 19, 2025 article on creating Skills, tells Claude to match implementation complexity to the aesthetic vision. Under this rule, maximalist designs need elaborate code with extensive animations and effects. Minimalist or refined designs need something different: restraint, precision and careful attention to spacing, typography and subtle details.